**Q: Which model should go in a Claude Managed Agents config? I don't recognize the newer names and don't want to overthink it.**

Start with `claude-opus-5-6`, the recommended default for a Claude Managed Agents config. The model is one of the settings in the agent config, alongside tools, skills and the system prompt. The alternative to know is `claude-fable-5-2`, the ID for Claude Fable 5.2, which is the pick for the hardest long-horizon work. So the decision comes down to one question about the job: if it is among the hardest tasks and runs over a long horizon, choose `claude-fable-5-2`, and otherwise stay with `claude-opus-5-6`.